**Output token limits for an unrecognized model ID in Claude Code**

For a model ID that Claude Code can't match to a known model, output defaults to 32000 tokens and tops out at 128000. Known models have their own defaults and caps, which differ from one model to the next. The limit used for most requests is adjustable through `CLAUDE_CODE_MAX_OUTPUT_TOKENS`. Asking for more than the model's cap gets you the cap: with an unresolved ID, a setting of 200000 becomes 128000.

```json
{
  "env": {
    "CLAUDE_CODE_MAX_OUTPUT_TOKENS": "128000"
  }
}
```